**Q: We have content scanning on in Claude Enterprise. I figured that means a version my pipeline uploads through the Plugins API is held back until it passes, so members keep the old one meanwhile. Correct?**

That is not the case for an unpinned organization-owned plugin, meaning one whose `served_version_pinned` is `false`. With content scanning on, a version uploaded through the Plugins API is normally served at once. A version served at once can leave members without the plugin while its scan runs, and also after a failed scan.

Publishing follows a different rule: a version that a member or an administrator publishes into the plugin is served and pinned when the publish goes through.

On a pinned plugin, API uploads are stored and not served until someone chooses them. You pin by choosing a version with `POST /v1/organizations/plugins/{plugin_id}`, and a pinned plugin cannot be unpinned.